A 401 carrying `{"error": "signature verification failed"}` is how the example Python handler for webhook-triggered Claude Managed Agents workers (beta) turns away a delivery that fails verification. The check runs ahead of everything else, so the self-hosted worker never starts for such a request. Producing that response means catching `standardwebhooks.WebhookVerificationError`, whose module arrives with the `anthropic[webhooks]` extra. The call that raises it is `client.beta.webhooks.unwrap()`, given the raw body `raw` and the request `headers`:

```python
try:
    event = client.beta.webhooks.unwrap(raw.decode(), headers=headers)
except standardwebhooks.WebhookVerificationError:
    return {"error": "signature verification failed"}, 401
```